**Decision guide: when oncall-setup tells Claude to ask and not assume**

The `oncall-setup` skill in Anthropic's oncall-kit repository reserves several decisions for the humans on the team.

*Where do incident records live?* The `incidents` capability, one of the slots that the kit maps to real tools, defaults to threads in the on-call channel because that needs no infrastructure. Per-incident channels, pager incident objects and tickets are the alternatives. Claude is to bind to the way the team declares incidents today and never to invent a new incident process during setup.

*Is the capability map right?* At the gate closing Phase 0 (Discover), Claude posts the map and asks the human to confirm or correct each binding, to name alert channels it could not discover, and to describe how an incident is declared. That last question is required even if it seems already answered, because, in the skill's words, "a guessed declaration convention poisons everything downstream."

*What history may be read?* Phase 1 (Mine) starts with a single message naming the material: pager incident history, incident threads and alert traffic in the named bound channels, and postmortem docs the user points to. The human chooses 30, 60 or 90 days and lists exclusions, which are absolute. Claude must not quote individuals or read other channels, and it must report its real coverage when retrieval falls short of the window.

*Who gets routed what?* For the routing tree in `ONCALL.md`, Claude compares CODEOWNERS or module ownership with who actually responded to each failure class. A disagreement becomes a question for Phase 2 (Interview).

*What if one person handled most incidents across classes?* Claude flags a bus-factor finding for the Interview, framed as team resilience and never as commentary on that person, and does not route around it itself.